# Worked Example: Walking the Zoom Video SDK from Factory to Raw Frames

Suppose a Windows application wants raw YUV frames of its own user's video. The Zoom plugin's Video SDK skill, part of `anthropics/knowledge-work-plugins`, describes the SDK as a service locator with a hierarchy five levels deep, so the job is a walk down a tree of singletons. SDK objects are reached by traversal and are not constructed by the application.

**Level 0.** Call the global factory `CreateZoomVideoSDKObj()`. It yields the root `IZoomVideoSDK*`, called `sdk` below.

**Level 1.** The root's lifecycle methods set things up. `initialize(params)` reports a `ZoomVideoSDKErrors` value, `addListener(delegate)` returns nothing, and `joinSession(context)` returns an `IZoomVideoSDKSession*`. `isInSession()` answers with a bool.

**Levels 2 and 3.** After joining, fetch the session and then a user:

```cpp
sdk->getSessionInfo()->getMyself()
```

This gives the local `IZoomVideoSDKUser*`. Calling `getRemoteUsers()` on the session would give the other participants, who share the same methods: `getUserID()`, `getUserName()`, `isHost()`, `isManager()`, `getVideoStatus()`, `getAudioStatus()`, `getShareActionList()` and `getRemoteCameraControlHelper()`.

**Level 4.** The user's `GetVideoPipe()` returns an `IZoomVideoSDKRawDataPipe*`, called `pipe` here.

**Level 5.** Subscribe with a resolution and your own `IZoomVideoSDKRawDataPipeDelegate`:

```cpp
pipe->subscribe(res, myDelegate)
```

Frames now reach the delegate's `onRawDataFrameReceived(YUVRawDataI420*)`, and status updates reach `onRawDataStatusChanged(status)`.

To stop receiving frames, call the pipe's `unSubscribe(delegate)`. To exit the session, call `leaveSession(end)` on the root, which returns `ZoomVideoSDKErrors`.